# Anatomy of a Claude Code channel event

A channel is an MCP server that pushes events from outside the terminal into a Claude Code session. Channels are in research preview, and Team and Enterprise organizations must explicitly enable them. A channel announces each event with one notification method, `notifications/claude/channel`, which accepts two params:

- `content`, a `string` holding the event body.
- `meta`, an optional `Record<string, string>` of routing context, such as a chat ID, a sender name or an alert severity.

In TypeScript with the `@modelcontextprotocol/sdk` package, the server sends the event by calling `mcp.notification()`, where `mcp` is its `Server` instance:

```ts
await mcp.notification({
  method: 'notifications/claude/channel',
  params: {
    content: 'build failed on main: https://ci.example.com/run/1234',
    meta: { severity: 'high', run_id: '1234' },
  },
})
```

The event reaches Claude's context wrapped in a `<channel>` tag. For a server configured with the name `your-channel`, the call above becomes:

```text
<channel source="your-channel" severity="high" run_id="1234">
build failed on main: https://ci.example.com/run/1234
</channel>
```

Each part of the tag has its own origin. The text between the opening and closing tags is `content`. The `severity` and `run_id` attributes come from the two `meta` entries, with one attribute per entry. The `source` attribute appears nowhere in the call, because it is filled in automatically from the server's configured name.

One rule limits what can become an attribute. Every `meta` key has to be an identifier built from letters, digits and underscores. `run_id` qualifies, while `run-id` does not: a key containing a hyphen or any other character is dropped silently, so its attribute never appears on the tag.